The debug timeline of an aquarium-care chatbot sorts events by `processed_at` and groups them by the text before the dot in their type. It crashed the day live reply text was enabled on the Claude Managed Agents stream.

Event deltas (beta) add two preview events, `event_start` and `event_delta`, and both differ from persisted events in two ways. First, they have no `id` or `processed_at` of their own. The only identifier they carry is that of the event they preview, found in `event.id` on `event_start` and in `event_id` on `event_delta`. Second, their type strings are the exception to the `{domain}.{action}` naming convention that persisted events such as `agent.message` follow.

A Python guard ahead of the sorting and grouping code solves both problems:

```python
if event.type in ("event_start", "event_delta"):
    render_preview(event)  # the app's own display function
    continue
```